**Decision Guide: Which vidIQ Plugin Component Fits the Question?**

The vidIQ plugin in the Claude plugin marketplace is made up of named components, each suited to a different kind of request. This guide covers four of them.

**Is the connection new, or has something failed?** Use `vidiq-get-started`. Connecting vidIQ MCP is its job, along with checking channels and credits, troubleshooting errors, recovering jobs, and choosing a workflow. It suits first-time setup, a check on the connection or its capabilities, and trouble with an account or a job.

**Did a video just go live on YouTube?** Use `vidiq-new-upload-review`. During an upload's first hours or days, it sets the video against the channel's performance at the same publication age, that is, the same length of time after publishing. It then recommends waiting, inspecting the packaging, or reassessing.

**Is the question about what viewers are saying?** Use `vidiq-comment-insights`. It searches YouTube comments for viewer phrases, questions, objections, and desired outcomes, all deidentified. Transcripts serve as context about the creator. Choose it for audience research or when working on hooks, titles, scripts, or offers.

**Is the question about other channels?** Use `vidiq-competitor-watchlist`. For an authorized YouTube channel, it audits the competitor watchlist, picks out direct competitors and format references, and discovers emerging channels. It can propose following or unfollowing channels, and it executes such changes when they have been explicitly approved.